Finance staff at a shipping firm approve invoices on an internal screen, and a developer asks Claude Opus 4.8 through the Claude API to generate a new version. The result has a warm cream background, serif display headings and terracotta buttons, which look out of place around rows of payment figures.

That look is Claude Opus 4.8's default design style. It is a poor fit for fintech and enterprise apps, and also for dashboards, dev tools and healthcare products. Because the default is persistent, the developer has to override it on purpose. Two approaches are reliable. The first is a concrete alternative spec that names the colors, typography and layout, which the model follows precisely. The second is to have the model propose several visual directions before it builds anything, let the user pick one, and implement only that one.